HTTP 401 from the Claude Compliance API arises in two situations. On every endpoint, a Compliance Access Key (`sk-ant-api01-...`) or Console Admin API key (`sk-ant-admin01-...`) that does not authenticate receives 401 Unauthorized rather than the bare 404 `Not found`. Two endpoints also return 401 when the key is missing or of the wrong type:

```text
GET /v1/compliance/organizations/{organization_id}/settings
GET /v1/compliance/organizations/{organization_id}/security_posture
```